What should the `catch` block name in a PHP endpoint for Claude Managed Agents webhooks? Verification goes through the beta call `$client->beta->webhooks->unwrap()`, which takes the raw body and headers and uses `ANTHROPIC_WEBHOOK_SIGNING_KEY` for its signature check. The call ends either with a typed event or with a throw. The thrown class is `WebhookException`, which the Claude PHP SDK keeps in the `Anthropic\Core\Exceptions` namespace.

```php
try {
    $event = $client->beta->webhooks->unwrap(file_get_contents('php://input'), getallheaders());
} catch (\Anthropic\Core\Exceptions\WebhookException $e) {
    // handle the request that produced no event
}
```